`billing_policy` is what a platform sends to choose the payer of a Claude API request under linked billing, the beta feature that bills a customer's linked Claude Console organization. A customer-paid request carries three things: the customer's user profile ID, the billing beta header, and `billing_policy` with `bill_to` set to `user_profile`. When the platform wants to pay for its own usage, it sends the request without `billing_policy`.